While working on a frontend, Ingrid sees a dim line appear in her Claude Code conversation:

```text
› Message from @api-worker: Schema migration finished (ctrl+o to expand)
```

She worries that Claude saw only this fragment and starts pasting in the rest from her other terminal.

The line is the preview of a cross-session message, meaning text that Claude in another of her sessions wrote to this one. Claude Code shows each incoming message as a dim one-line preview with the sender's name and the message's first line, cut with `…` when it's long. The preview stays in the conversation afterward.

Ingrid can stop pasting. The preview shortens only what she sees, and Claude reads the full message whether or not she expands it. To read it herself, she presses `Ctrl+O`.